**My preflight check fetches a file's metadata from Claude's Files API, gets a normal reply, and then the Messages call using that file fails. How can both happen?**

That pattern matches an expired file. Once a file passes its `expires_at` timestamp, its content is unusable: a Messages request that references it fails before inference, and `GET /v1/files/{file_id}/content` returns a 404 error. The metadata at `GET /v1/files/{file_id}`, however, remains readable for up to 30 days, with `expires_at` in the past. The file also keeps appearing in list responses during that window.

A successful metadata lookup therefore doesn't prove that the file is usable. Have your preflight compare `expires_at` with the current time, and apply the same filter to list results.